Entries in `inference.headers` whose names differ only by `_` and `-` collide on self-hosted Claude Managed Agents 0.20.0. The setting holds your custom headers, and this release reads an underscore in a name as a hyphen, so the two spellings become one repeated name. A repeated name stops the server from starting. When upgrading from 0.18.0, which treats these names differently, keep one entry of each such pair and remove the other.